**A quiet server log does not mean it is too early to renew**

With 45 days left on its key, a self-hosted Claude Managed Agents install on Kubernetes logs nothing about expiry, yet renewal already works. The server chart's `helm upgrade` replaces the charts' own key any time it expires within 60 days. Warnings start later, in the last 30 days, when every request that uses the key produces a line beginning `environment key is within 30 days of expiry`. Both windows count back from the end of the 365-day validity of the environment key.